Checking an MCP OAuth credential that is stored in a Managed Agents vault produces a `BetaManagedAgentsCredentialValidation` in the Anthropic Rust SDK. The request is a POST to the credential's path with one more segment, `/v1/vaults/{vault_id}/credentials/{credential_id}/mcp_oauth_validate`, so the URL carries both the vault ID and the credential ID. That last segment is also the name of the beta method: `mcp_oauth_validate(CredentialMcpOAuthValidateParams)`, found on `client.beta().vaults().credentials()`.

```rust
// validate_params is a CredentialMcpOAuthValidateParams
client.beta().vaults().credentials().mcp_oauth_validate(validate_params).await
```